**Q: With prompt caching for Claude on Amazon Bedrock, how do the first call and later calls differ? My very first request can't have anything to reuse, right?**

Right. The initial request is the one that writes to the cache: Claude does its preprocessing on the input (tokenizing, creating embeddings, adding context) and stores the results. Follow-up requests that include the same content can read from the cache, so Claude reuses the earlier work instead of starting from scratch.

Take a prompt like "Please summarize this" with a document. The first request writes the work done on that prompt to the cache. A follow-up that contains the same prompt reads it back. The reuse applies only to content that is the same as what was sent earlier.